A land-surveying firm's map agent needs two kinds of secrets. One is a stored credential for a parcel-records tool server. The other is an API key that the agent's shell commands use to download imagery. The developer's first draft puts both in a text file inside the sandbox.

Self-hosted Claude Managed Agents offers two mechanisms instead. Vault credentials are kept by the server in a secret manager, which can be AWS Secrets Manager, Google Cloud Secret Manager, HashiCorp Vault, or Azure Key Vault. That suits the parcel-records credential. Environment variable credentials suit the imagery key: they let the agent's commands call a service while the sandbox holds only a placeholder. The egress gateway is the component that puts the real value into the agent's requests.